Replies from an online store's support chatbot are meant to be brief, so its developer set a small output limit. Customers sometimes stay in one chat for a long time, and she is now adding automatic summaries of older messages. She assumes the output limit concerns only what the customer reads.

Under threshold compaction, the beta Claude Messages API feature that condenses older context into a `compaction` block at a token trigger, `max_tokens` also caps the summary. A limit sized for short replies therefore restricts the summary's length as well, and it should leave room for a long one. Anthropic's examples use `max_tokens=16000`, shown here with the Python SDK:

```python
response = client.beta.messages.create(
    betas=["compact-2026-01-12"],
    model="claude-opus-5-6",
    # Also caps the summary, so leave room for a long one
    max_tokens=16000,
    messages=messages,
    context_management={"edits": [{"type": "compact_20260112"}]},
)
```